**Is the transparency log a signed copy of my whole Activity Feed, history included?**

*That's how I pictured it when I first heard the name.*

It is narrower than that in two ways. First, the transparency log (beta) records Access Transparency events, meaning the types `anthropic_access` and `cmek_preserve`. Second, the rule for what gets appended is tied to time: each such event recorded for your organization after the log was created is appended to it. The log is created when the first Access Transparency event is recorded following enablement. Within that scope, it is an append-only, cryptographically signed record that Anthropic maintains for your organization and that you read through the Compliance API.